A teacher who codes on the side asks Claude for one worked math problem per request, but the replies sometimes run on after the marker `END` that she asked for. She trims the extra text afterward with a script.

The `stop_sequences` parameter ends generation at that point. In the Message Batches API (`POST /v1/messages/batches`), it is an optional array of custom strings in a request's `params`, and the model stops generating when it encounters one of them.

```json
"stop_sequences": ["END"]
```

The response tells her what happened. On a match, `stop_reason` is `"stop_sequence"`, and the response's `stop_sequence` field holds the string that matched, here `END`. If the model completes its turn naturally, `stop_reason` is `"end_turn"`. With several strings in the array, the `stop_sequence` field shows which one ended the reply.